**Maintaining conversation context with the Anthropic API: two requirements**

Conversation context for Claude in the Anthropic API rests on two things that the developer does. The first is to manually maintain a list of all messages in code. The second is to send the complete message history with every request. Both are needed, since the API stores no messages: the list preserves what has been said, and sending the whole list lets Claude see it on the current call.